A chess-training site's coding agent seeks a second opinion at unpredictable points, and the developer would like a steady two or three consultations per task.

The agent's executor model reaches a stronger model through the advisor tool, in beta with the header `advisor-tool-2026-03-01`. Anthropic suggests two system-prompt blocks for coding tasks that aim at consistent timing and around two to three calls each. Their order matters.

The timing block, which says when to call, is prepended to the executor's system prompt. It opens like this:

```text
You have access to an `advisor` tool backed by a stronger reviewer model.
```

The advice-handling block, which says how to treat the answer, goes directly after it and opens like this:

```text
Give the advice serious weight.
```

Any other sentence that mentions the advisor, including the developer's own notes about chess-engine code, belongs after both blocks.